**My tool-level description is thorough, so I left the individual arguments as bare `{"type": "string"}`. The tool's called `do_it`. Good enough for Claude?**

Both choices deserve a fix. For Claude API tools, the name should be clear and descriptive, in the style of `send_email`, `search_database` or `get_weather`, and `do_it` says nothing about the action. Separately, every property in `input_schema` should have its own `description`, even when the tool's overall description is detailed. A `location` string on a weather tool shows the pattern:

```json
"location": {
  "type": "string",
  "description": "City and state, e.g., San Francisco, CA"
}
```

That one line states what the string should hold and gives a sample of the format. Rename the tool after what it does, then add a similar line to each argument.